**Claude Cowork on a Team plan: questions from new users**

Claude Cowork lets Claude carry out multi-step tasks such as organizing files or drafting reports. On Team plans it is available in Claude Desktop, and in beta on the web and Claude Mobile.

**Can I send my Cowork session to a teammate?**
No. Session sharing is one of the capabilities that is not yet available. Individual artifacts made during a session can be shared, though, so pass those along instead.

**A plugin works on my desktop but not in my browser. Why?**
Check whether the plugin, which is a package of skills, connectors, and sub-agents, includes local MCP servers. Plugins of that kind run through the Claude Desktop app only. The same desktop-only limit covers live artifacts created before August 19, 2026.

**Cowork opened with "Setting up Claude's workspace." Is something broken?**
Nothing is wrong. The notice is normal and appears when Cowork updates to its most recent version to pick up fixes and improvements.

**A friend on a Max plan has a feedback button. Where is mine?**
The in-app feedback button is the route for Free, Pro, Max, and Ultra plans. People on Team or Enterprise plans won't see one in the app.

**How do I suggest an improvement, then?**
On a Team or Enterprise plan, take the suggestion to your organization admin or to your Anthropic Contact. Anthropic is iterating on Cowork based on feedback.